Before coding a crawler that finds Model Context Protocol (MCP) servers by domain, Yusuf has two questions. Where is the canonical lookup path defined? And must the server descriptions change in lockstep with the domain-level listings that point to them?

Those descriptions are MCP Server Cards, metadata documents read before connecting. The listings are AI Catalogs, a decentralized, protocol-agnostic mechanism for identifying AI artifacts. According to SEP-2127, the proposal created on 2026-01-21, the canonical discovery path and the relationship to the AI Catalog are specified in the extension's own repository, `modelcontextprotocol/experimental-ext-server-card` on GitHub, in the discovery document under its `docs` folder. Yusuf should implement the crawler's lookup steps from there.

The two formats are not tied in lockstep. Server Cards can be developed and iterated on independently of the AI Catalog, as long as catalog entries can identify Server Cards hosted and maintained elsewhere.